`CLAUDE_CODE_MAX_CONTEXT_TOKENS` holds a single value per device, and Claude Desktop sessions on an LLM gateway apply it to every unrecognized model ID for which they would assume 200K tokens. The administrator should therefore choose the smallest context window among the models behind those IDs. Requests fail once they pass the limit that the gateway or provider accepts, so a value sized for the largest model would be too high for the others.